**Q: I made the DCF heatmap first. Do I call it chart_01?**

No. Task 4 (Chart Generation) of the initiating-coverage skill in anthropics/financial-services numbers charts sequentially by their position in the report, not by the order in which you create them. The DCF (discounted cash flow) sensitivity heatmap is chart 28 even if you draw it first, and number 01 belongs to stock price performance. Every file follows one naming format, a number followed by a description:

```
chart_[NUMBER]_[DESCRIPTION].png

chart_01_stock_price_performance.png
chart_03_revenue_by_product_stacked_area.png
chart_28_dcf_sensitivity_heatmap.png
```

Your heatmap should therefore be saved as `chart_28_dcf_sensitivity_heatmap.png`.